**Why a score limit works in one script and not its twin**

Two Python scripts at a wine-review site ask Claude for a rating between 0 and 100. One describes the result with a Pydantic model. The other pastes a hand-written schema containing `minimum` and `maximum` into `output_config`. The maintainer expected them to be interchangeable.

They are treated differently. Structured outputs, which hold Claude's response to a JSON schema, don't support numerical constraints such as those two. The Python and TypeScript SDKs cope by removing unsupported constraints from the schema sent to the API and validating them client-side. That help applies only to Pydantic models and Zod schemas.

A raw schema in `output_config` is sent unchanged, unsupported keywords included. The second script should either switch to a Pydantic model, or drop `minimum` and `maximum` from its schema and check the range in its own code.